**Q: In the assistant-ui Managed Agents quickstart, I figured a session gets created the moment I click "New chat". Is that how it works?**

Not quite: creation happens on the first message. In Anthropic's assistant-ui quickstart, the sidebar's thread list adapter calls `sessions.create()` from its `initialize()` method, and assistant-ui invokes `initialize()` when the first message is sent. That first message also retitles the Claude Managed Agents session server-side. Because the title is set on the session itself, the app's sidebar and the Anthropic Console show the same name for the conversation.